A game studio's agent maintains lore files for a fantasy world and sometimes removes local ones while tidying up. The writers want new lore saved as usual, but nothing ever erased from the shared collection.

With Claude Managed Agents self-hosted sandboxes (beta), that collection is a memory store, synced by the SDK's `EnvironmentWorker`. Its delete-propagation option decides what a local deletion does to the store. The option is `memory_sync_deletions` in Python, `memorySyncDeletions` in TypeScript and `MemorySyncDeletions` in Go.

- `"enabled"`, the default, deletes from the store once a later sync confirms the file is still gone.
- `"log_only"` runs the same checks and only logs what it would delete.
- `"disabled"` never deletes from the store.

The studio wants the third value. In Python:

```python
EnvironmentWorker(client, workdir="/workspace", memory_sync_deletions="disabled")
```

Uploads and downloads are unaffected by this option, so new and edited lore still syncs.